How do I expense a taxi? Who approves a new vendor? The finance channel at Owen's company sees these questions weekly, and the team settled the answers long ago. Owen would rather Claude give those answers than work one out from old Slack threads every time.

What Claude Tag needs here is a runbook: the team's own document of settled answers. It is useful when people keep posting the same questions, because Claude no longer has to derive an answer from the channel's history each time. The team keeps it in whatever form it already uses, such as a Google Doc.

A runbook can say three kinds of things:

- which requests have a standard answer
- which requests route to an owner
- which requests the team answers itself

Owen might list taxis under the first, vendor approvals under the second, and budget disputes under the third.